An office manager at an architecture firm keeps years of project folders in Box and has started using Claude for everyday work. She wonders whether the two can be connected, so that Claude can work with what the firm already stores instead of with text she copies over by hand.

The Claude plugin marketplace on claude.com lists a plugin named Box for this purpose. Its listing states the aim in one line: "Find, analyze and create with Box content in Claude." Those three verbs match her needs, which are locating material held in Box, examining it, and making new work with it. The listing is at https://claude.com/marketplace/plugins/box. It describes the plugin as working from Claude Code and includes a link to view the plugin's source.